# Incident Review: Expired Requests and a Small Overspend in a Moderation Backlog

**Summary.** A forum operator used Claude's Message Batches API, which processes Messages API requests asynchronously in bulk, to classify a large backlog of user posts. Many batches were submitted in one evening. Three surprises followed, and each matches how the platform is designed to behave.

**Finding 1: Some requests expired.** The team planned around the fact that most batches complete within 1 hour and treated it as a promise. The firm boundary is 24 hours: results are accessible when all messages complete or after 24 hours, whichever comes first, and a batch that has not finished processing by then expires. Processing can be slowed based on current demand and on the customer's own request volume, and more requests might expire at 24 hours when that happens.

**Finding 2: The submitter tracked only one rate limit.** It paced its HTTP calls and nothing else. Message Batches API rate limits cover two things: the HTTP requests, and the number of requests within a batch that are waiting to be processed.

**Finding 3: Spending passed the cap.** The bill ended a little above the spend limit configured for the Workspace in the Claude Console. Batches run with high throughput and concurrent processing, so they might go slightly over that limit.

**Side note.** An on-call engineer first saw no batches at all because her requests ran in the staging Workspace. Batches are scoped to a Workspace, and a request can view the batches and results created in the Workspace it runs in.

**Actions.** Schedule against 24 hours, monitor waiting requests, and leave headroom under the spend limit.